Getting a first answer about organic traffic from Claude through Windsor.ai involves some setup: a sign-in to the Windsor.ai organic traffic Model Context Protocol (MCP) server, and connections to sources like Google Business Profile, Google Search Console and Google Analytics 4 (GA4). Reconnecting those sources is covered as well. The Windsor.ai for Organic Traffic plugin gives this job to the skill named `organic-traffic-get-started`.